Claude in Microsoft 365, the add-in for Word, Excel, PowerPoint and Outlook, supports a handoff from Word to Excel. Partway through a memo, the user can ask "Build the market-sizing model behind option 2." Excel opens, pulls the assumptions from the brief Claude just read in Word, and builds a multi-tab model whose formulas the user can inspect.